**I've reviewed plenty of synopses where the hypothesis gets buried in the statistics chapter. My understanding is that the clinical-trial-protocol skill from anthropics/healthcare puts a hypothesis statement right in the Study Description row. Correct?**

Yes. Anthropic's clinical-trial-protocol skill tells Claude to write the Study Description row of the Synopsis, the summary table in Section 1.1 of the protocol, as a summary of 3-5 sentences, and a hypothesis statement is one of its listed elements. The summary covers six things: the study purpose, the population, the intervention or interventions, the comparator, the primary outcome and the hypothesis statement. The comparator carries the condition "if applicable", so it appears in the description when the study has one.